**Q: We preload container images onto our Kubernetes nodes. After upgrading self-hosted Claude Managed Agents from 0.16.0, no sandboxes come up. Which setting did I miss?**

Look at `image.pullPolicy`. Clusters that preload images on nodes must set it to `IfNotPresent` when upgrading from 0.16.0 or an earlier release, and sandboxes don't start without it.

```yaml
image:
  pullPolicy: IfNotPresent
```

The setting belongs in the sandbox values file, such as `cma-values.yaml`. If you maintain several sandbox values files, add it to every one of them.